# Test plan for a Python custom tool loop in Claude Managed Agents

The unit under test is a Python SDK loop that serves custom tools, the tools your own system executes, for a Claude Managed Agents session (beta). `call_tool` and `approved_by_user` are application functions.

```python
def send(payload):
    client.beta.sessions.events.send(session.id, events=[payload])

def send_result(event):
    send({
        "type": "user.custom_tool_result",
        "custom_tool_use_id": event.id,
        "content": [{"type": "text", "text": call_tool(event.name, event.input)}],
    })

with client.beta.sessions.events.stream(session.id) as stream:
    for event in stream:
        match event.type:
            case "agent.custom_tool_use":
                match event.evaluated_permission:
                    case "allow":
                        send_result(event)
                    case "ask":
                        approved = approved_by_user(event.name, event.input)
                        send({
                            "type": "user.tool_confirmation",
                            "tool_use_id": event.id,
                            "result": "allow" if approved else "deny",
                        })
                        if approved:
                            send_result(event)
            case "session.status_idle" if event.stop_reason.type != "requires_action":
                break
```

| Input | Expected behavior |
| --- | --- |
| Call with `"allow"` | The tool runs with the event's name and input, and one result is sent whose `custom_tool_use_id` is the event's ID. |
| Call with `"ask"`, approved | A confirmation with `"allow"` goes out, followed by the result. |
| Call with `"ask"`, refused | Only a confirmation with `"deny"` goes out. |
| Denied call | No result is sent, because the server answers the call itself. |
| Idle with `requires_action` | The loop keeps reading, since tool calls still need answers. |
| Idle with `end_turn` | The loop exits. The agent finished or was interrupted, and a `user.message` gives it more work. |
| Idle with `budget_reached` | The loop exits. Tracked list cost reached the budget, which must be changed or removed. |

Record these known gaps as unsupported cases. The loop does not survive dropped streams or restarts. It still runs the tool when a call closes during approval, as after an interrupt or another client's denial. It leaves confirmations for built-in and MCP tools unanswered.